User OAuth (authorization_code / PKCE) is the Zoom app type for per-user actions that involve user consent. For these apps, the Token + Scope Playbook in the partner-built Zoom plugin advises refreshing tokens and retrying the request when the Zoom REST API returns this code and message:

```
code=201 "Access token is expired."
```

The plugin is published in Anthropic's knowledge-work-plugins repository, and the advice sits in the playbook's step on token expiry and refresh.